**Twenty-minute tool, so how long to hold on?**

If an agent's slowest custom tool needs about 20 minutes, the application should be prepared to wait more than 20 minutes for it after Claude ends its turn. It shouldn't wait forever either: at a point of its own choosing, it ends whichever calls remain running. With async tools on the Claude API, that point is the application's own limit on waiting after `end_turn`.